**Why agent memory needs periodic consolidation**

An agent in Claude Managed Agents saves what it learns to a memory store while it works. Each write is local and incremental. Across many sessions the effects add up, and the store fills with repeated entries, entries that contradict each other, and entries that have gone stale.

Dreams, a research preview feature on the Claude API, address this buildup. A dream is an asynchronous job with two inputs. The first is a memory store that already exists, which Claude verifies, deduplicates and reorganizes. The second is a group of sessions, at least 1 and at most 100. Claude mines the transcripts of those sessions for patterns and insights and folds them into the result.

The result is a new, reorganized memory store. Duplicates are merged, the latest value replaces any stale or contradicted entry, and insights drawn from the inputs are surfaced.

Suppose a coding agent recorded a user's preferred indentation style in three separate sessions and the user later changed that preference. A dream is built for this kind of case: it merges the repeats and puts the latest value in place of the outdated one.

All of this work lands in an output memory store that is separate from the input. The dream never modifies the input store. A developer can inspect what the dream produced and throw it away if it disappoints, and the original memory is still exactly as it was.